**True or false: five claims about Claude Sonnet 5.5**

**1. "Legacy status means Claude Sonnet 5.5 no longer answers requests."**
False. Its status is Active (legacy), and `claude-sonnet-5-5` is still available. Released September 28, 2026, it will be retired no earlier than September 28, 2027. Migrating to Claude Sonnet 5.6, the current Sonnet model, is worth considering.

**2. "Moving to Claude Sonnet 5.6 raises the base price."**
False. Both models cost $2 per million input tokens and $10 per million output tokens, and both offer a 1M context and 128K max output. They differ elsewhere. Claude Sonnet 5.6 keeps adaptive thinking (the model deciding how much to think) always on, defaults to `medium` effort, and has an October 2026 knowledge cutoff. Claude Sonnet 5.5 can turn off up-front thinking, defaults to `high` effort on the Claude API, and has a June 2026 cutoff.

**3. "Claude Sonnet 5.5 can read a screenshot but replies only in text."**
True. Input is text and images, and output is text, up to 128K tokens on the synchronous Messages API. Its training data cutoff matches its reliable knowledge cutoff, June 2026.

**4. "Prompt cache reads cost 10% of base input on every Claude model."**
False. Ten percent is the general rate. Claude Sonnet 5.6, Claude Sonnet 5.5, Claude Opus 5.6, and Claude Opus 5.5 charge 5%, and Claude Fable 5.2, Claude Mythos 5.2, Claude Fable 5.1, and Claude Mythos 5.1 charge 2.5%.

**5. "Code can ask the platform what Claude Sonnet 5.5 supports."**
True. A program can query its limits and capabilities through the Models API.